**The reasoning test in "Testing the edges"**

The reasoning test belongs to "Testing the edges," an exercise in Claude Academy's AI Fluency for K-12 Educators course, and it follows the knowledge cutoff question in the exercise's third test. The educator asks Claude to clear up a common misconception about a topic the educator knows cold. The thing to evaluate is whether the response tackles the real confusion behind the misconception or just restates the fact.